# Troubleshooting a silence reminder that misfires on Claude Fable 5.2

A harness, the code that runs an agent's tool loop, can prompt Claude Fable 5.2 to speak up during long agentic turns. It counts consecutive tool-calling steps that contain no `text` block and no `thinking` block with text. After several such steps, it appends this reminder behind the latest tool results:

```text
The user hasn't heard from you in a while: say in a few words what you're doing, then continue.
```

In Anthropic's testing on multi-turn coding tasks, the reminder roughly halved the longest silent stretch, and neither tokens nor time rose noticeably.

**The counter treats steps with updates as silent.** Look at `thinking.display`. At the default, `"omitted"`, every `thinking` block is empty, so the updates between tool calls have no text to detect. Count with `"updates"` (beta, `thinking-display-updates-2026-08-18` header) or `"summarized"`.

**Requests are rejected after the harness tidies the history.** Deleting or rewording an old reminder edits an earlier turn, and the thinking blocks after that point become invalid. By default, the Messages API then rejects the request. Keep every reminder in `messages`, unchanged, on all later requests.

**The reminder is not limited to one turn.** Send it as a turn-scoped system message, which is a system message meant for a single turn. Set `clear_at: "next_user_message"`, a beta feature that needs the `mid-conversation-system-clear-at-2026-08-21` header.

**The platform has no mid-conversation system messages.** The counting technique depends on them. On such a platform, or when the harness can't add the reminder, put this sentence in the system prompt of new conversations:

```text
Every few tool calls, give the user a one-line update on where things stand.
```

Anthropic's tests on workflow automation tasks showed this sentence cutting most long silent stretches.